`managed-settings.json` is the file where an administrator writes Claude Code managed settings, and it can disable prompt caching for an organization. Prompt caching is the API's reuse of request content that it processed recently. The file needs an `env` block holding one variable:

```json
{
  "env": {
    "DISABLE_PROMPT_CACHING": "1"
  }
}
```

Two details matter here. `DISABLE_PROMPT_CACHING` is nested inside `env`, not placed at the top level of the JSON object. Its value is the quoted string `"1"`. With this in place, caching is off for all models, and the full history is reprocessed each turn.